For Zoom Contact Center Smart Embed login and origin problems, the Zoom plugin's Contact Center reference gives four checks. Verify that the allowed domain configuration exactly matches the production origin. Validate `origin` usage and the assumptions made about the `postMessage` contract. Check iframe, sandbox and CSP restrictions for hosted environments. Finally, reproduce the failure on a minimal page holding only the embed, which isolates interference from the app layer.